**Did the turbine log review pause or not?**

At a wind farm, a technician interrupts the agent to take a phone call. Afterward he can't tell whether the review of maintenance logs is still moving.

His uncertainty matches how Claude Managed Agents (beta) behaves. The review is a workflow run, a program the agent wrote that the server executes in the background. Following a `user.interrupt`, open runs might pause or might keep running, and their events might not reveal which. They might also wait for a `user.message` asking the agent to continue them, so the app's Continue button should send that message.

Waiting too long has a cost: a paused run's lifetime keeps passing, and the run can end with `timeout_error` while paused. The app should keep handling events, because any run that ends after the interrupt still sends `workflow_run.status_ended`.